**I've got a Google service account file for one system and a plain login for another. Which credential types do I pick in a Claude Tag Bundle?**

Use `gcp_service_account_key` for the Google file and `basic` for the login. In the Claude Tag API (beta, Claude Enterprise organizations only), the type of a Bundle credential follows from the secret in your hands:

| Your secret | Type |
| --- | --- |
| API key or token that goes in an HTTP header | `bearer` |
| Username and password | `basic` |
| Google Cloud service account key file | `gcp_service_account_key` |
| Private key for the OAuth 2.0 JSON Web Token (JWT) bearer flow | `oauth2_jwt_bearer` |

The Bundle stores the credential so that Claude can work with the service from Slack.